**Opening a host to one tool or one surface**

An administrator of Claude Desktop on third-party (3P) can open a host to Web Fetch while keeping it closed to shell commands, or open it in just the Claude tab or just Code sessions. From version 20.3155.0, this is done by writing an object entry instead of a plain host name, with `"tools": ["WebFetch"]` to restrict the tool or `surfaces` (`"claude"`, `"code"`) to restrict the place. Whichever member is missing places no restriction, and at least one must be present. Web Fetch-only entries have no effect in Code sessions. These objects go in `allowedEgressHosts`:

```json
{ "host": "docs.example.com", "surfaces": ["code"] }
```